The Claude Console lives at platform.claude.com, and it should not be confused with the console that a self-hosted Claude Managed Agents server provides. The second one is a webpage served by your own server at its API address. Its view is limited to that server: the agents, sessions, and other resources it lists are only the ones that exist there.